A drive-through ordering company runs its menu assistant in two places. One franchise group uses the Claude API, and another uses Claude Models on Google Cloud (Anthropic managed). Queues are long at lunchtime, and the developer wants one speedier configuration that works for both groups.

Fast mode in Claude Managed Agents (beta) is requested with `speed: "fast"` in the agent's `model` object, and availability depends on both model and platform. Claude Opus 5.5 accepts it on the Claude API and on Claude Models on Google Cloud (Anthropic managed). Claude Opus 5 accepts it on the Claude API only, which would leave the Google Cloud group out. Opus 5.5 is the model that fits both:

```python
# Python, passed to client.beta.agents.create
model={"id": "claude-opus-5-5", "speed": "fast"}
```

A bare model string uses `standard` speed, so the object form is needed. This availability describes Managed Agents, and Messages API requests need checking separately.